`max_tokens` and `model_context_window_exceeded` are the two size-related values of `stop_reason` in the Claude Messages API. The first says that the output reached the `max_tokens` limit in the request; raise that limit or continue the response. The second says that the response filled the model's context window; treat it as truncated. For both values, a request that enables Resumable Messages (a beta feature that lets one turn span several requests) follows that feature's steps instead.